Thinking block-binding controls (`thinking.block_binding` plus `input_transformations`) are unconfirmed on Claude Models on Google Cloud (Anthropic managed), and so are Managed Agents webhooks. Unconfirmed means not verified either way: check whether the feature's docs page names this platform, and if it doesn't, test before relying on it. OpenTelemetry tracing of API spans to destinations has a similar condition. It is available on this platform only if the API tracing docs page names the platform.